Write-and-read-back and tool-list inspection are two wiring probes used in `/claude-api hillclimb` for evals of Claude agents. A wiring probe is a one-off test that the mechanism behind a score works end-to-end. The first probe writes a value and reads it back through the same path that the eval uses. The second confirms that a tool the score depends on actually appears in the agent's tool list. Either is run before the first round of tuning.